**Starting a deployment on the spot**

Priya, a developer at a logistics firm, has an agent deployment set up on the Claude API. A colleague asks to see it work during a meeting in ten minutes, and she needs a way to start it herself, right away.

The Run Deployment Now endpoint of the Claude API does this. It is a beta endpoint that runs an existing deployment immediately. She sends a POST request to a path that contains her deployment's identifier:

```
POST /v1/deployments/{deployment_id}/run
```

Priya replaces `{deployment_id}` with the unique identifier of the deployment. Anthropic's example request for this beta endpoint carries the header `anthropic-beta: managed-agents-2026-04-01`. The call returns a `BetaManagedAgentsDeploymentRun` object, which records whether a session was created for this execution.